**Empty `processed_at` values by SDK language**

`processed_at` (Java, PHP: `processedAt`; C#, Go: `ProcessedAt`) is set when a Claude Managed Agents (beta) event finishes processing. On an event you sent, it stays empty while the event is queued behind earlier ones. Empty means `null`, or `None` in Python and Rust, `nil` in Ruby, `Optional.empty()` in Java, and `time.Time{}` in Go. Three event types are processed on receipt and are echoed back with the timestamp filled in: `user.define_outcome`, `user.custom_tool_result` and `user.tool_result`.